**Finding the Claude Desktop version that a hold settles on**

The version a device shows when an update hold lands may not be the one it keeps, since Claude Desktop can still install something it downloaded earlier. One restart per user reveals the version to target, and that is the release whose remote server and Claude Code the SSH hosts should receive. Updates through apt on Linux, and through the Store for the Microsoft Store package, must be held in those places as well. These steps follow the delivery of `disableAutoUpdates`.